**One provider record that the script cannot edit**

A developer at a used-textbook marketplace wrote a script that edits the identity providers registered with Claude Platform. It succeeds on every record except the one that her infrastructure pipeline signs in through, using a rule scoped to `org:admin`.

These records are Workload Identity Federation (WIF) federation issuers (`fdis_...`). The Admin API reads one with `GET` and updates one with `POST`:

```
/v1/organizations/federation_issuers/{issuer_id}
```

Updates have a limit. When an issuer backs a federation rule (a binding from issuer to service account) whose `oauth_scope` is neither `workspace:developer` nor `workspace:inference`, an OAuth caller cannot update it. Her pipeline's `org:admin` rule puts its issuer in that group. An Admin API key is no way around this, because these endpoints don't accept one; they take only an OAuth access token with `org:admin`, plus the API version header.